Is the new refresh token being saved to the database, and does the code update `refresh_token` as well as `access_token`? Those are the two debugging questions that the partner-built Zoom plugin's OAuth token lifecycle guide poses for an app that is sending Zoom an old refresh token, one already replaced when an earlier refresh rotated it. The visible symptom of that mistake is a refresh failing with error 4735, "Invalid refresh token".